An ID starting with `chan_` on a remote session in the Claude Enterprise Compliance API refers to a project in the new projects experience, where sessions are marked `claude_projects` in `product_surface`. Other claude.ai projects have IDs starting with `claude_proj_`. A `null` in the same spot has two possible readings: the session sits outside any project, or it outlasted a deleted project from the new projects experience. The field in the session list that holds these values is `claude_project_id`.